**An Azure admin asked me which role to grant so that my Claude requests in Microsoft Foundry stop failing with `403 Forbidden`. What do I tell her?**

Ask for **Foundry User** or **Cognitive Services User** on the Foundry resource. Both are examples of an appropriate role in Azure role-based access control (RBAC), the system that governs what an Azure account may do.

A `403 Forbidden` from Claude in Microsoft Foundry can mean that your Azure account lacks the necessary permissions, and the documented fix is to make sure a suitable RBAC role is assigned. Missing permissions are a possible cause of the error, not a guaranteed one. An incorrect API key or an expired Microsoft Entra ID token shows up differently, as `401 Unauthorized` or `Invalid API key`.